**Change request: opt the customer-traffic account out of account-level EFS and Enterprise Data Controls**

**Background.** We serve Claude to our own customers (end customers) through Amazon Bedrock, and Anthropic has approved us as an Enterprise Frontier Safeguards (EFS) platform. Under this arrangement each end customer who uses EFS gets a Bedrock project in our AWS account, linked to their own user profile in our Anthropic organization. EFS is on for those projects and off for the account.

**Reason for the change.** If our AWS Organization enrolls, this account can inherit both EFS and Enterprise Data Controls. An explicit opt-out prevents that.

**Risk of skipping it.** EFS belongs only on the projects of eligible end customers, and we attest to each customer's eligibility separately. EFS across the whole account or AWS Organization defeats that isolation. It can also cause a 400 error on requests that don't name a linked project.

**Commands.**

```bash
aws bedrock put-trusted-access-program-account-enrollment \
  --program-identifier anthropic-efs \
  --opt-in disabled \
  --region us-east-1

aws bedrock put-trusted-access-program-account-enrollment \
  --program-identifier anthropic-edc \
  --opt-in disabled \
  --region us-east-1
```

**Risk of making it.** Turning off these two programs could also end zero data retention on an account that has it. The approver must confirm that the target account has neither zero data retention nor EFS for our own traffic, since such an account shouldn't be used for the platform.

**Note for the approver.** Two of the three identifiers look alike. `anthropic-efs` and `anthropic-edc` (Enterprise Data Controls) are disabled here. The third, `anthropic-efs-platform`, is the program we applied to, and it gets `--opt-in enabled` in the enrollment that follows this change.